After an afternoon of trying out registration through Claude, the developer of a bookkeeping app for bakeries has leftovers: the connector is still added in her Claude account, a new account sits in the app's user table, and her browser is logged in.

The test procedure for sign-up from your connector, the beta feature where Claude offers **Continue with Claude** to people adding a connector, ends with a cleanup in three parts. She removes the connector from Claude, deletes the account that the test created in her product, and logs out.

The cleanup also restores the starting conditions for another run. A sign-up test needs a Claude account whose email address has no account in the product, so that a new account gets created, and a browser that isn't logged in to the product. Leaving the test account in place would break the first condition.